`response.stop_reason` controls the agent loop for Claude thinking with tools in the Python SDK. Each pass sends a Messages API request and stores the response as the assistant message. Any value other than `"tool_use"` ends the loop; otherwise one user message holding a list of tool results is appended.

```python
while True:
    response = send()
    messages.append({"role": "assistant", "content": response.content})
    if response.stop_reason != "tool_use":
        break
    results = [
        {"type": "tool_result", "tool_use_id": block.id,
         "content": RECORDS.get(str(block.input["id"]), "Not found")}
        for block in response.content
        if block.type == "tool_use"
    ]
    messages.append({"role": "user", "content": results})
```

`send()` wraps `client.messages.create`, and `RECORDS` is a lookup dictionary.